**Docker Compose prerequisites apply to every added MCP tunnel host**

The Docker Compose prerequisites for Claude Enterprise MCP tunnels cover an added host, meaning a further host that joins a tunnel already set up elsewhere. Among them are an IP allowlist entry for that host and its outbound connections. Meet them before you begin the steps for adding it. Two tasks stay off the added host: don't run setup there, and don't schedule certificate renewal there.